**How to Mock a Backend and Log Eval Trials, Following the Claude Cookbook's Cost Guide**

In the Claude Cookbook's "Cost Optimization on the Claude API" notebook (Python, Anthropic SDK), the agent under test adjusts claims for Acme Insurance. Acme is a fictional auto insurer, and the scenario stands in for a case that Anthropic's Applied AI team might handle in the field. Two pieces of scaffolding make the agent measurable.

**Step 1: Replace the production backend with CSV files.** Synthetic data in `assets/` gives the agent its environment context without any underlying infrastructure. Four files are read with `csv.DictReader`: `claims.csv`, `repair_parts.csv`, `damage_photos.csv` and `prior_claims.csv`.

```python
with open("assets/claims.csv") as f:
    CLAIMS = {r["id"]: r for r in csv.DictReader(f)}
with open("assets/repair_parts.csv") as f:
    PARTS = list(csv.DictReader(f))
PHOTOS = {}
with open("assets/damage_photos.csv") as f:
    for r in csv.DictReader(f):
        PHOTOS.setdefault(r["claim_id"], []).append(r)
```

Prior claims are grouped in the same way, keyed by `policyholder_id`.

**Step 2: Print one line per trial.** A trial is one run of the eval for a given configuration. The notebook defines `trial_header()` to print column names and `trial_row(label, trial, res, note="")` to print each result. With made-up numbers, a call looks like this:

```python
trial_header()
res = {"correct": 9, "n": 10, "per_task": 0.15, "turns": 48, "misses": ["claim-7"]}
trial_row("baseline", 1, res)
```

The line reports config, trial, pass/n, requests, $ / task, $ / 10k tasks and misses. Here pass/n reads `9/10`, and the 10k column multiplies per-task cost by 10,000 to give `$1,500`. A trial with no misses shows a dash, and any `note` appears in parentheses at the end.